Before-and-after values for a Google Cloud project's Google-managed data controls are reported per region in the Claude Compliance API activity feed. The earlier value sits in `previous_value` and the later one in `current_value`. Both are optional: a region that had no value beforehand has no `previous_value`, and a region left with no value has no `current_value`. The `region` field gives a code like `us`, while `type` names the setting as `"cmek_external_key_id"`, `"storage_bucket"` or `"unspecified"`. These objects make up the `updates` array of the `platform_google_managed_project_data_controls_updated` activity from `GET /v1/compliance/activities`.